Check Point's Workforce AI Security integrates with the Claude Compliance API to give enterprises audit-grade visibility into Claude usage across surfaces and organization-level MCP (Model Context Protocol) servers. It offers per-user and per-surface usage analytics. It also performs content-level exposure analysis across chats and uploaded files, flagging PII (personally identifiable information), credentials, and regulated data for existing security workflows. The Compliance API provides chats and uploaded files for Claude Enterprise; prompts and model responses are not available for Claude Platform.